**Negotiated pricing just started: what to expect in the Console**

Expect a possible delay of a day or more between the moment negotiated pricing becomes effective and the moment HIPAA readiness can be seen in the Claude Console on Claude Models on Google Cloud (Anthropic managed). What you are waiting for is the **HIPAA compliance** card. Two situations call for contacting Anthropic, through your account representative or the sales team: the card still hasn't appeared, or your organization doesn't satisfy the requirements for enabling HIPAA readiness.